A file lookup returns at once, a test run takes minutes, and a call without its required `package` input can't run at all. An application using async tools on the Claude Messages API answers these differently. The lookup gets a normal final result. The test run is launched in the background, after any approval and value checks against your own records if the tool is risky, and is reported as `"running"`. The broken call, like an unknown tool or one that raised, is reported as `"failed"`. Both values go in the `status` field of the call's first `tool_result`:

```json
{"type": "tool_result", "tool_use_id": "<id of the call>", "content": "Missing input: package", "status": "failed"}
```